After a week of asking Claude about her inbox through the Gmail connector, Amara, a project coordinator at a construction firm, wishes Claude could reach another tool her team relies on every day. For now she exports data from that tool and uploads it to the chat.

Gmail is one of many connectors, which are links that let Claude work with an outside service. To use Claude with a different service, Amara goes to the Connectors directory at https://claude.ai/customize/connectors in claude.ai, looks for a connector for that service, and connects it.

She has used this directory before, since it is where she found Gmail. The Claude apps documentation has a page for this job, titled "Add a connector from the directory", which covers finding a connector for another service and connecting it.